A hobbyist who just built a desktop PC installs Ubuntu 22.04 and the Claude desktop app. He wants Claude to work through a long task on his woodworking plans, but the app answers with "Cowork requires hardware virtualization (KVM)". He starts searching apt for something to install.

This fix happens in the firmware instead. Cowork, the part of the Claude desktop app for longer agentic work, runs its tasks on Linux (beta) inside a virtual machine hosted with QEMU and KVM, and that requires hardware virtualization to be turned on. The message means it isn't. He opens the machine's firmware settings, turns on hardware virtualization, and then starts the Claude desktop app again. The fresh start matters: the app evaluates Cowork's requirements once, at launch.